Whether Claude answers your artifact comment unaided in Claude Code (v2.1.228 or later) comes down to the session's permission mode. An artifact is a web page the session published to claude.ai. If the mode lets the reply be posted without asking you, Claude handles the thread by itself. If approval is needed and you aren't in plan mode, expect one request to read the thread and a second to post, announced by `Comments are waiting on Artifact: <name>`. Should a subsequent comment bring no such notice, tell Claude yourself to read it and respond.